A placeholder name given to a session in Claude Managed Agents (beta) does not have to be final. Once the application knows what the work is about, it can replace the name, and it can revise the session's metadata too. Both edits are sent as a `POST` to `/v1/sessions/{session_id}`, setting `title` or `metadata`. The operation is called UpdateSession. Python and TypeScript developers invoke it as `client.beta.sessions.update`, Go developers as `client.Beta.Sessions.Update`, and the SDK sets the `managed-agents-2026-04-01` beta header automatically.